`CLAUDE_CODE_DISABLE_ATTACHMENTS` controls attachment processing in Claude Code. With the environment variable set to `1`, that processing is off, and a file mention written with `@` syntax goes out as plain text. Claude Code no longer expands the mention into the content of the file. Project settings and local settings cannot supply this variable, because Claude Code ignores it there. Exporting it in the shell before launch works:

```bash
export CLAUDE_CODE_DISABLE_ATTACHMENTS=1
claude
```